**What credential should my shell have before the EFS key and bucket calls?**

*Experienced with the Admin API, new to Enterprise Frontier Safeguards. We serve Claude models to customers from a Google Cloud project.*

Use an admin access token from the `ant` CLI. Registering an encryption key and saving buckets for Enterprise Frontier Safeguards (EFS, in beta, or Preview in Google Cloud's terms) both go through the Admin API, yet an Admin API key from the Claude Console can't save buckets or keys. Clear the API key variable, sign in with admin access, and export the token:

```bash
unset ANTHROPIC_API_KEY
ant auth login --profile admin --admin
export ANTHROPIC_AUTH_TOKEN=$(ant auth print-credentials \
  --profile admin --access-token)
```

That token is short-lived, so rerun the `export` line after any 401 error. The setup requires the Organization Admin role in your Anthropic organization.